# Worked example: a first Claude Security Project for a checkout team

A team on Claude Enterprise wants to use Claude Security, the beta vulnerability-scanning capability in Claude.ai. It owns a checkout backend, which lives in one folder of a large monorepo, and a client app kept in a separate repository.

**Creating the Project.** An engineer goes to claude.ai/security (the Security icon in the left sidebar leads there too), clicks "New project", and names it after the team. A Project is the unit of access control and billing, and one Project per service or team keeps findings attributable.

**Adding repositories.** She adds both the monorepo and the client app, using two of the eight repository slots. Because they work together and share a Project, Claude can trace issues across them.

**Scoping the monorepo.** She sets the folder scope to the checkout folder and excludes folders she doesn't need covered. A narrower scope increases determinism and focuses Claude's attention. It does not hide code: Claude can still trace logic and pull context from the broader codebase when needed, excluded folders included.

**Adding what the code can't show.** She writes notes on how the backend is deployed, who can reach it, and which risks the team has accepted, and attaches an architecture document. Claude keeps this in the Project's threat model and uses it to decide what to flag and how to rate it. The threat model and documents are on the Resources tab, where people with the Full role can edit them.

**Starting the scan.** After she clicks "Create project", Claude reads the code, writes the threat model, and runs a deep baseline scan. She leaves the page, since the scan may take several minutes or hours depending on repository size. Claude then watches for new commits and scans continuously.